The Owner of a small consultancy's Claude organization finds that full prompts and replies clutter the log search, where he only looks for errors. He wants an organization-wide way to leave the text out.

In Cowork's OpenTelemetry monitoring (Team and Enterprise plans), he saves an empty **Content capture** selection. These checkboxes choose what events carry beyond metadata, and they aren't shown to every organization yet. If they show, he opens **Organization settings > Data and privacy**, clears every checkbox, and saves. If the organization has no saved selection, he clicks **Save with none selected** instead.

New chats, and new Cowork sessions that follow the checkboxes, then carry no content. Chats and sessions that already started can carry content for longer. Sessions on a user's computer follow the checkboxes from Claude Desktop 1.26832.0, and sessions on third-party deployments follow the `otlpContentCapture` key instead.